**Q: I saw something called Saily among the Claude plugins. What is it?**

Saily is an eSIM store, and it is listed as a plugin in the Claude marketplace. An eSIM is a digital SIM that takes the place of a physical card. Saily sells mobile data plans for travel in this form, with coverage across 190+ countries. The marketplace listing sums the plugin up as "Browse and buy eSIM data plans for 190+ countries." The connection runs through the Saily MCP (Model Context Protocol) server, which lets AI agents browse those plans by country, compare prices and data allowances, and help a user purchase an eSIM.